**Q: Does Claude's protocol drafting skill look at comparable products and studies? Which databases?**

Yes, it checks two. The Clinical Trial Protocol Draft Generation demo skill for Claude reviews OpenFDA and ClinicalTrials.gov, looking for predicate devices and similar trials. That review is one of four things the skill does while producing an initial phase 2 or phase 3 protocol draft for a new medical device or investigational drug. The other three are searching FDA guidances for classification and pathway, running a sample size calculator to determine the treatment arm, and drafting the full protocol on the formal FDA/NIH template.